**Self-test: configuring verification of the Access Transparency transparency log**

These exercises concern the transparency log (beta), which eligible Access Transparency customers read through the Compliance API.

**1. A script builds the log origin from `organization_uuid` in an Activity Feed response. The value is correct. Is the script acceptable?**
No. The origin, `axt.anthropic.com/<organization UUID>`, must be derived by you from the UUID on the Claude Console Organization page, `platform.claude.com/settings/organization`. That value ties a checkpoint to your organization, so taking it from the API being verified defeats its role.

**2. Can a parent-organization key fetch the logs of two enrolled children in one call?**
No. Each request reads a single organization's log. The key must send `organization_id` for one child, as a UUID or an `org_...` tagged ID, and omitting it returns `400`. An organization-level key may skip the parameter or name only its own organization.

**3. The `organization_id` is present and well formed, yet `400` persists. What else could be wrong?**
The `anthropic-version` value may be empty or unavailable, a query parameter may be unknown, an endpoint parameter may be invalid, or the Compliance API may not be enabled. The error also appears when the key covers the whole parent organization and the Compliance API is enabled for your organization but not for the parent.

**4. A job verifies weekly and stores nothing between runs. Name two corrections.**
Run it at least daily, with hourly being reasonable, as a new checkpoint is published each time the log grows. Also keep the last verified checkpoint in durable storage, because only that saved checkpoint shows consistency since you started watching instead of consistency today.